Adding up revenue from a ledger, a processor, a storefront, and a point-of-sale (POS) system produces an inflated figure, in some cases by more than double. An owner who notices the inflation loses trust in the entire report. To prevent this, Claude is instructed to "Pick one revenue source and say which." That instruction is the double-count rule of business-pulse, the skill in Anthropic's Small Business plugin that assembles a pulse report for the owner.